**Does prompt-audit only look at wording?**

*Is `/claude-api prompt-audit` basically a style checker for prompts, or would it catch real bugs?*

It reads request code too, so it can catch failures. Run in Claude Code against a support-desk project, its top finding was an outage:

```text
1. budget_tokens returns a 400 on Opus 5 (support_agent.py:10). This code
   does not run against its own target model.
```

That is, the code sent `budget_tokens`, which Claude Opus 5 answers with a 400 error. The same run flagged contradictory rules, such as confirming before every refund versus processing every eligible refund immediately. It also flagged a `<scratchpad>` with "reason step by step," since that reasoning is now a request parameter rather than prose.